According to the gotchas file of the growth-pulse skill, in Anthropic's small-business plugin, an ad platform's conversion count and the CRM's lead count normally disagree because they use different attribution windows and different definitions. Choosing whichever number flatters the business misleads the owner. The skill's instruction to Claude is: "Report both, name the gap, and say which you used and why." Its example settles on the CRM number, since that is what the team actually worked.